Does application code need to build a model-specific URL or pick an `anthropic_version` value to call Claude on Google's Agent Platform? With cURL it does: the endpoint URL names the model, and the version sits in the body. With the Anthropic SDK it doesn't. For Claude Models on Google Cloud (Google managed), the SDK places the `model` argument in the URL on the developer's behalf and fills `anthropic_version` with whichever API version it uses for the Claude API.